`seen_event_ids` is the set that removes duplicates in the Python SDK reconnect pattern for Claude Managed Agents (beta). It is built from `client.beta.sessions.events.list(session.id)` while the already open stream buffers events. The loop skips `event_start` and `event_delta` types, since delta previews aren't enabled on this connection, skips known IDs, and records each new ID.

```python
with client.beta.sessions.events.stream(session.id) as stream:
    history = client.beta.sessions.events.list(session.id)
    seen_event_ids = {past_event.id for past_event in history}

    for event in stream:
        if event.type == "event_start" or event.type == "event_delta":
            continue
        if event.id in seen_event_ids:
            continue
        seen_event_ids.add(event.id)
        if event.type == "session.status_idle":
            break
```